Before a Rust server acts on a webhook delivery from Claude Managed Agents (beta), it should confirm the signature and timestamp on the request, then turn the payload into an event. One SDK call covers both the checks and the parsing. Given the unmodified body and the headers, `verify` on `client.beta().webhooks()` hands back the parsed event.

```rust
// body: raw request body, headers: request headers
let webhooks = client.beta().webhooks();
let event = webhooks.verify(&body, &headers)?;
```